**The `settings` object for Claude Tag Slack channels**

`settings` carries a Slack channel's configuration in the Claude Tag API, a beta for Claude Enterprise organizations. It accepts six fields:

- `enabled`: whether Claude is on, `true` or `false`
- `instructions`: guidance that Claude reads in every session, up to 8,192 characters
- `model`: the model that new sessions start on
- `environment_id`: the environment that sessions run in
- `guest_policy`: what Claude does with Slack guests present and in channels shared with another company
- `reply_mode`: when Claude replies

Some values aren't available in every channel or organization.